**When does the Anthropic Java SDK complain about a mistyped response?**

*I've always assumed that if `client.messages().create(params)` returns normally, every field in the response matched its expected type. Is that a safe assumption?*

Under the default settings, it isn't. The Anthropic Java SDK does not throw an exception when the Claude API returns a response that doesn't match the expected type, so the call can return normally despite a mismatch. The SDK throws `AnthropicInvalidDataException` only if you directly access the mismatched property. As a result, the exception can surface later, in whichever code reads that property.

To check the whole response upfront, call `validate()` on it, or set `responseValidation(true)` either in a request's `RequestOptions` or on the client builder.